Your cloud provider's account team is whom to contact if you serve Claude somewhere other than Claude Platform, Amazon Bedrock, Claude Platform on AWS or either form of Claude Models on Google Cloud, and that platform is one where the feature can be offered. The feature, which puts customers' safety data in a bucket held by you or by them, is Enterprise Frontier Safeguards (EFS). For customer traffic it remains in beta, and only select models support it.